# Decision Guide: Which Data Feeds a Cash Flow Snapshot

The cash-flow-snapshot skill in Anthropic's Small Business plugin builds a 30/60/90-day cash forecast and needs at least one data source. It accepts a ledger MCP connector (MYOB, NetSuite, QuickBooks, Xero or Zoho Books), a PayPal, Shopify, Square or Stripe MCP connector, or an uploaded file as a CSV fallback. The skill's instructions to Claude depend on what is available.

**Several connectors are live.** Claude is told to pull from every one of them in a single batch.

**Two ledgers are connected.** The five ledgers are peers, so none wins by default. Claude asks which is the source of record and takes totals from that ledger alone.

**Only Shopify is connected.** That is enough to run. Orders, read with `list-orders`, serve as the inflow, which for a commerce business is often the largest one, and payout timing is added to them.

**Shopify's payout read fails.** This can happen because the connector's scopes exclude Shopify Payments. Claude then asks the owner for the payout schedule and models from it. Inferring a lag is never allowed.

**Nothing is connected and no file is attached.** Claude asks the user either to connect a source or to upload income/expense data as a CSV.

**A CSV arrives.** It needs four columns, with flexible naming: date, amount, type (income or expense) and description. When the columns are ambiguous, Claude displays the header row and has the user confirm the mapping.

Whichever branch applies, the output notes the sources that were used, because that choice affects how wide the forecast's confidence bands are.